**ACH, check, card, or vendor portal**

Vendors get paid in different ways, and a proposed batch of bill payments can be arranged along those lines. Claude is instructed to sort the proposal by four methods: ACH bank transfer, check, card, or vendor portal, according to how each vendor is paid. The owner carries out the payments afterward, since the proposal only stages them. This arrangement is specified by the ap-processor skill, found in Anthropic's Small Business plugin.